A two-person game studio wants a nightly job in which an agent reviews the level-scripting code. Their Java service already has an agent, an environment and a store of credentials, and they need one call that brings these together with their code on GitHub.

In Claude Managed Agents, that call is session creation under `client.beta()` in the Java SDK. It references the existing agent and environment by ID, attaches the vault that holds the GitHub MCP credential, and mounts the repository as a session resource:

```java
var session = client.beta().sessions().create(SessionCreateParams.builder()
    .agent(agent.id())
    .environmentId(environment.id())
    .asyncTools(BetaManagedAgentsSessionAsyncToolsEnabledParams.builder().build())
    .addVaultId(vault.id())
    .addResource(BetaManagedAgentsGitHubRepositoryResourceParams.builder()
        .url("https://github.com/org/repo")
        .mountPath("/workspace/repo")
        .authorizationToken("ghp_your_github_token")
        .build())
    .build());
```

The studio substitutes its own URL, path and token. Agents are persistent, so the nightly job reuses the stored agent ID and leaves `agents().create` to setup code.